**Q: Which input type handles the right mouse button in the computer toolset of Claude's beta Messages API, and where does the click go if no position is supplied?**

The type is `BetaComputerRightClickInput`, the input for the `right_click` action. It clicks the right mouse button at the specified (x, y) pixel coordinate. When `coordinate` is omitted, the click goes to the current cursor position.

This matches how the toolset treats the other two buttons: `BetaComputerLeftClickInput` for `left_click` and `BetaComputerMiddleClickInput` for `middle_click` also use the given coordinate if there is one and the cursor's present location if there isn't. A right click with no `coordinate` is valid and doesn't need a position filled in.